`hooks` and `statusLine` from the Enterprise Admin Console take effect in Claude Code (2.1.336 or later) only on a computer that accepts the organization's commands. A computer that has no managed settings accepts them, with one exception: it doesn't if another organization's commands ran in the developer's user account in the last 30 days.